Hana administers a data team's repository and has four wishes for her pull request rules. Each maps to a rule key in the Claude Approvals policy file, `.claude/approvals.yml`. Several involve classifiers, such as `claude/code_review`, whose answers rules can read.

She wants a classifier to run without any rule hinging on its result. `advisory` lists classifiers to run without making a rule depend on their answers.

She wants control over which sign-offs survive new commits. `reuse`, a condition or a map, sets which earlier approvals and classifier answers still count after a push that changes the diff.

She wants to decide who can dismiss what a classifier reports. `findings`, a map, sets who may close a classifier's finding.

She also wants to stop pasting the same settings into each rule. `use` takes a list of `"@name"` items and copies the keys of those locals, defined under the top-level `locals` key, into the rule.